Drone pilots upload field notes to a crop-survey reporting tool built on the Amazon Bedrock InvokeModel API. The first analysis deserves full effort, caption edits afterward do not, and the developer has shortlisted Claude Sonnet 5.5, Claude Sonnet 5.6 and Claude Haiku 5.5.

Per-message effort lowers the level for later turns while the cached prefix still matches. On Amazon Bedrock (`bedrock-runtime`) it is in beta for six models: Claude Fable 5.2, Claude Mythos 5.2, Claude Fable 5.1, Claude Opus 5.6, Claude Opus 5.5 and Claude Sonnet 5.6. From the shortlist only Claude Sonnet 5.6 remains, because it is the sole Sonnet model listed and no Haiku model appears.

This route requires the beta value in the request body's `anthropic_beta` array:

```json
"anthropic_beta": ["mid-conversation-output-config-2026-07-01"]
```

Before the caption request, the tool appends this entry to `messages`:

```json
{"role": "system", "content": [], "output_config": {"effort": "low"}}
```